After auditing a wedding-planning assistant on Claude Sonnet 5.5, a contractor is unsure how to close the write-up, since the client only wants to know what happens now. The audit was a preserved-thinking migration, which finds history edits that invalidate earlier `thinking` blocks on the Claude API. Its report ends with "Next step / approvals needed", and that section names one of these outcomes:

- a measurement budget to approve;
- an eval prerequisite, for behavior-affecting fixes that have no eval yet (a minimal one starts from a frozen set of 20-30 real conversations);
- "no changes recommended".

In the contractor's measured slice, thinking was replayed on most turns and nothing was dropped. That result earns "no changes recommended", which counts as a successful outcome and should be stated plainly.